# How to run a Claude Desktop SSH session inside a Docker container

Use this procedure when the container publishes no SSH port. The connection goes through a `ProxyCommand`, an SSH setting that names a command to carry the connection. A `RemoteCommand` doesn't work for this purpose: when the `~/.ssh/config` entry enters a container with `RemoteCommand`, Claude Desktop's session runs on the machine that `ssh` logs in to, not in the container.

1. **Prepare the container.** It needs the OpenSSH server and a host key that survives image rebuilds. `ssh` must also be able to log in as the container user without prompting you.
2. **Add an entry to `~/.ssh/config`.** The entry below launches an SSH server inside the container for every connection. Substitute your own values for the container `devbox`, the user `dev`, and the machine `build.example.com`.

   ```text
   Host devbox-container
     User dev
     ProxyCommand ssh build.example.com docker exec -i devbox /usr/sbin/sshd -i
   ```

3. **Clean up the machine's own entry.** Remove both `RemoteCommand` and `RequestTTY` from the entry for `build.example.com` if it sets either one. From then on, `ssh build.example.com` gives you a shell on that machine rather than in the container.
4. **Test from a terminal on your computer.** Run `ssh devbox-container`, fix whatever it reports, and repeat until you get a shell in the container with no prompt.
5. **Connect from Desktop.** Type `devbox-container` into the **SSH host** field.